Starting the whole server, saving a dummy password, and watching for errors: that is the routine a developer at a dental-lab order-tracking company follows whenever someone edits the permissions on the team's secret manager. Her agents run on a self-hosted Claude Managed Agents server, which writes the secrets of vault credentials (the stored credentials that agents use) under a reserved name prefix in that manager.

The `cma-server validate-store` command replaces the routine. It creates a test secret under the configured prefix, reads it, and deletes it, and it does all three without starting the server. Run it before the server's first start, and again after any policy change. On a host, with the server's environment, the command is:

```bash
./cma-server validate-store -config /etc/cma-server/config.yaml
```

A passing run ends with a line that says `pass` and exits with code `0`.